"Invalid signature" is one of the errors that can appear when joining a Zoom Video SDK session fails. The Video SDK troubleshooting reference in the Zoom plugin, a partner-built Claude plugin in the anthropics/knowledge-work-plugins repository, gives its possible cause as a JWT (JSON Web Token) that is malformed or expired. The solution it lists is to regenerate the signature server-side.